# Questions and Answers: Helpers, Recording States and Links in the Zoom Video SDK for Linux

These answers follow the Video SDK Linux reference in the Zoom plugin, a Claude plugin for planning, building and debugging Zoom integrations, kept in Anthropic's knowledge-work-plugins repository.

**Which recording states does the SDK define?**
The `RecordingStatus` enum names five: `Recording_Start`, `Recording_Stop`, `Recording_Pause`, `Recording_Connecting` and `Recording_DiskFull`.

**Where is the header for the recording helper?**
It is in the `helpers/` folder with the other helper headers:

```cpp
#include "helpers/zoom_video_sdk_recording_helper_interface.h"
```

**Can other helper filenames be worked out from that one?**
Most can. The usual form is `zoom_video_sdk_<feature>_helper_interface.h`, and besides `recording` the feature part can be `user`, `audio`, `video`, `share`, `chat`, `livestream`, `livetranscription`, `phone` or `video_source`. Audio controls, for instance, use `helpers/zoom_video_sdk_audio_helper_interface.h`.

**Which essential helper headers break the pattern?**
Two of them lack the `_helper_interface.h` ending. The command channel header and the header for sending raw audio data are included like this:

```cpp
#include "helpers/zoom_video_sdk_cmd_channel_interface.h"
#include "helpers/zoom_video_sdk_audio_send_rawdata_interface.h"
```

**Is there sample code to read?**
The reference points to `zoom/videosdk-linux-raw-recording-sample` on GitHub.

**Where are Zoom's own documents?**
Official docs are at developers.zoom.us/docs/video-sdk/linux/, and the API reference is at marketplacefront.zoom.us/sdk/custom/linux/. The plugin's reference also lists the developer forum at devforum.zoom.us.